Start with a specific pain point, build a plugin, then iterate: Anthropic says four of its own teams adopted Claude Cowork in this sequence despite doing very different jobs. The four stand for data-heavy work (finance), document-heavy work (legal), relationship-heavy work (sales) and cross-functional work (product). Viewed another way, every team went up the same five adoption levels, each applying them to its own kind of work. The account appears in Anthropic's guide "How teams at Anthropic use Claude Cowork."